When you decide what goes into version control for an Anthropic Terraform provider project, two kinds of file get opposite answers. Commit `.terraform.lock.hcl`, which keeps every machine on the same provider release, and never commit a `.tfstate` file. CI needs similar care. If a pipeline keeps state or plan artifacts, handle them as secrets, and handle every saved plan that way too.